Claude Academy offers a tutorial on the behavioral indicators of the 4 Ds of AI fluency. It gives a full list of the AI fluency behaviors cited in the Anthropic Education Report: The AI Fluency Index. A reader who opens the tutorial gets the complete set of behaviors that the report cites, gathered in one place rather than limited to a selection.